The Vanta connector is a Claude marketplace plugin for reading from and managing a trust management program within Vanta, and part of its tool list concerns privacy and data. Those tools include `createControllerProcessingActivity`, `createDataController`, `createDataInventoryCustomFields`, `createDataSubjectRequest`, `createPrivacyAssessment`, `createPrivacyAssessmentVersion` and `createProcessorCategoryOfProcessing`. Their availability depends on the features enabled for the connected organization and on the permissions of the user.